An organization that keeps its Slack configuration in a repository needs Claude's channel settings to follow it. With the beta Claude Tag API for Claude Enterprise, entries are keyed by Slack's own IDs, which locate each channel, and missing channels get set up. Next, the values each returned channel stores are checked against the repository. Differing settings are then sent and undeclared ones cleared, with exceptions for reply mode and restricted runner pools. This routine is a sync from version control.